Samir, a data analyst, has a working local MCP server and has spent an afternoon writing a metadata file from scratch and zipping folders by hand so that Claude Desktop can install it.

The MCPB CLI does both jobs. MCPB stands for MCP Bundle, a `.mcpb` zip archive containing a local MCP server and a `manifest.json`. The CLI generates the manifest and packs the bundle. Samir installs it globally with npm:

```bash
npm install -g @anthropic-ai/mcpb
```

He then generates the manifest:

```bash
mcpb init
```

Finally, he packs the server and manifest into a `.mcpb` file:

```bash
mcpb pack
```

Double-clicking the generated file installs it in Claude Desktop, where Samir can test it.